Finding which thinking block the Claude API removed comes down to following a path such as `messages.7.content.0` into the `messages` array exactly as your request sent it. The Messages API supplies that location for each block removed by the preserved-thinking checks, along with a `reason` such as `prefix_binding_mismatch`. With the `thinking-binding-controls-2026-08-01` beta header set, the information appears in the response field `input_transformations`, in an entry whose `type` is `thinking_dropped`.